In a multi-turn exchange with the Claude API, tokens from an earlier turn can be reused on later turns rather than processed again. The feature that does this is prompt caching. Anthropic's Applied AI team lists it as the second item of its seven-step cost checklist in the Claude Cookbook, ahead of input token management and well ahead of model selection.